**`mcp__github__search_issues` in the flaky-test follow-up**

`mcp__github__search_issues`, a tool of the GitHub MCP (Model Context Protocol) server, was the only tool called in a follow-up turn recorded in the Claude Cookbook's Observability Agent notebook (September 12, 2025). The agent used it once to look for flaky tests. The limit came from a plain-language sentence in the prompt, "You can only make one tool call.", sent through the cookbook's Python helper `send_query`:

```python
result2 = await send_query(
    "Are there any flaky tests in the recent failures? You can only make one tool call.",
    continue_conversation=True,
)
```